When people asked for new group spaces in the Model Context Protocol (MCP) community, it was sometimes not obvious why another group needed to exist. To draw clear lines between groups, and to give community moderators and maintainers a central say on "what are the right layers of abstraction", the group creation templates gained questions like "flag potential overlap with other IG's", where IG means Interest Group. That design came from SEP-1302 (created 2025-08-05, status Final), the proposal that formalized Working Groups and Interest Groups in MCP governance.